MCP (Model Context Protocol) clients should already treat incoming sampling and elicitation requests as part of a request they sent themselves, such as `tools/call`, `resources/read` or `prompts/get`. For that reason, making the association mandatory created no required work on the client side. A client that also accepts out-of-band requests, meaning ones with no link to its outbound traffic, may be able to become simpler. This was the client guidance in SEP-2260, created on 2026-02-16.